**Finding the name, geo and attachment values of a config**

The label `"prod-us-key"` in the Claude API's sample CMEK external key config is stored in `display_name`, while the short value `"us"` is stored in `geo`. The word `"attached"` is one level deeper: it is the `type` inside an object, `{"type": "attached"}`, held by the `attachment` field. These are sample values from the 200 response of Get External Key, the beta endpoint `GET /v1/organizations/external_keys/{external_key_id}`.